To grant an organization member's pending request for a higher spend limit from the command line, POST the new amount to the request's `approve` path on the Claude API. With the request ID in `SPEND_LIMIT_INCREASE_REQUEST_ID` and the key in `ANTHROPIC_API_KEY`, the command is:

```bash
curl https://api.anthropic.com/v1/organizations/spend_limit_increase_requests/$SPEND_LIMIT_INCREASE_REQUEST_ID/approve \
    -H 'Content-Type: application/json' \
    -H 'anthropic-version: 2026-10-21' \
    -H "Authorization: Bearer $ANTHROPIC_API_KEY" \
    -d '{"amount": "50000", "period": "monthly"}'
```

Leaving out `period` makes it default to the period the member was blocked on. The operation is the beta endpoint named Approve Spend Limit Increase Request.